Clara, an operations analyst, uses Claude Code with an MCP server that pulls invoices and reports from her company's document store. On an older version, asking for a PDF filled the conversation with a wall of random-looking characters, which was the file encoded as raw base64 text. She took to downloading documents by hand.

Updating to Claude Code 2.1.69 (March 5, 2026) or later removes the need for that. The release changed how binary content from MCP tools is handled: tools that return PDFs, Office documents or audio now save the decoded bytes to disk with the correct file extension, instead of dumping raw base64 into the conversation context.

WebFetch, the tool that retrieves web content, changed too. It began saving binary responses alongside its summary. Clara can check her installed version with `claude --version`.